**Q: Our users get a confirmation pop-up when they open an external link from our Claude connector. It's a bit annoying. Can we get rid of it for our own site?**

That depends on how your MCP server is connected to Claude. A directory connector, one listed in Anthropic's directory after review, can allowlist external link destinations, and users skip the confirmation modal for links to those destinations.

A custom connector, which a user or an organization Owner adds by entering the server URL, has no way to allowlist destinations. If skipping that modal for your site is important, the directory listing is the route that supports it.